**One route per cloud for Managed Agents, right?**

*My mental model is one AWS option and one Google option for defining agents. We're weighing both clouds, so correct me if that's off.*

The Google half is right, but AWS has two. Claude Managed Agents agent configurations, the reusable and versioned definitions that sessions reference by ID, are available as follows:

| Cloud | Option | Status |
| --- | --- | --- |
| AWS | Amazon Bedrock | Beta |
| AWS | Claude Platform on AWS | Beta |
| Google Cloud | Claude Models on Google Cloud (Anthropic managed) | Beta |

Since all three options are in Beta, status alone won't separate them. When you compare the two AWS options, note that some of agent setup works differently on Amazon Bedrock.